**Q: We finished a slimmer system prompt and a smaller tool list. Can we push them into chats that are already open?**

Hold them for new conversations. Input-token reductions on the Claude API, such as trimming instructions, deferring tools with tool search or swapping in narrower tools, work by editing `system` or `tools`. Those edits belong between conversations rather than in the middle of one.

The reason is prompt caching: changing the tools, or editing anything already sent, can restart the cache, and cache reads are what lower time to first token. Let open chats finish on their current configuration. If a live conversation needs a new instruction, use an append-only form, a mid-conversation system message, instead of rewriting `system`.